**Why do Anthropic's Go module paths end in `/v2` now?**

I come from Python, where a major release keeps its package name. Which paths changed, and is this Anthropic's own convention?

**Answer:** It's a rule of Go: a module at major version 2 or later must have a path that ends in that version. Anthropic's Go SDK and its `ant` CLI both reached 2.0.0 with Claude API version `2026-10-21`, so each got a new module path:

```text
github.com/anthropics/anthropic-sdk-go/v2    (Go SDK)
github.com/anthropics/anthropic-cli/v2       (ant CLI)
```

For the SDK, your import statements need the new prefix. For the CLI, the change matters if you install with `go install`, where the path without `/v2` continues to fetch the latest v1 release without warning.